**Writing an allowlist in our config. Which Opus, Sonnet and Haiku IDs belong under interleaved thinking?**

For interleaved thinking, Claude's reasoning between tool calls, these IDs are supported:

- **Opus:** `claude-opus-5-6`, `claude-opus-5-5`, `claude-opus-5`, `claude-opus-4-8`, `claude-opus-4-7`, `claude-opus-4-6`
- **Sonnet:** `claude-sonnet-5-6`, `claude-sonnet-5-5`, `claude-sonnet-5`, `claude-sonnet-4-6`
- **Haiku:** `claude-haiku-5-5`

Two more need a flag in your config rather than a plain entry. `claude-opus-4-5-20251101` (Claude Opus 4.5) and `claude-haiku-4-5-20251001` (Claude Haiku 4.5) are supported, but they interleave only with extended thinking, which is deprecated, together with the beta whose header is `interleaved-thinking-2025-05-14`. Fable and Mythos models also support the feature, if your list later grows beyond these three families.